A customer-managed key's audit log is the record of who uses the encryption key that you attached to an Enterprise Frontier Safeguards (EFS) workspace, a beta capability of Claude Platform. After the key takes effect, calls from Anthropic appear in it, though not one call for each request. Set aside the calls that your own team makes, and everything left should come from the identity that the setup page for your key's service names. Report any other caller to your Anthropic account team.